**`external_keys.create` for a Google Cloud EFS key**

`client.organization.external_keys.create` in the Python SDK registers a Cloud KMS key with Anthropic. Platforms call it, signed in with admin access, when they use their own key for Enterprise Frontier Safeguards (EFS, in beta) on Claude models on Google Cloud. It takes a `display_name` and a `provider_config` with type `gcp` and the key's full name. Save the `id` in the response, which starts with `ekey_`.

```python
client = anthropic.Anthropic()

external_key = client.organization.external_keys.create(
    display_name="efs-google-cloud-us",
    provider_config={
        "type": "gcp",
        "key_name": "projects/KEY_PROJECT_ID/locations/LOCATION/keyRings/KEY_RING/cryptoKeys/KEY",
    },
)

print(external_key.id)
```